**How many ways in for search results, per API?**

*Messages API versus Managed Agents. Short version, please.*

Two for the Messages API and one for Managed Agents. A `search_result` block packages your own text with a source and title for Claude. On the Messages API you can return such blocks in a tool result, which suits real-time searches, or place them directly in a user message, which suits content you have already fetched. Managed Agents supports the tool result route alone, such as a `user.custom_tool_result` event, and does not accept the blocks in `user.message` events. It also requires `citations` on each block, with `enabled` set to `true`, and leaves citations out of `agent.message` events.